A cursor or page token taken from a successfully returned page of Anthropic's Compliance API stays valid. When a request fails with a 5xx status, a timeout, or a network error, the position does not advance, so the client repeats the request with the same cursor. It should adopt the next cursor only after storing the page that cursor points past. Page tokens on the local session endpoints are an exception over longer pauses.